An hour into chasing a flaky payment test, Tomás has a Claude Code session packed with stack traces and dead ends. His opening messages, which laid out coding rules and the goal, still matter. He considers starting over and pasting those instructions in again.

The rewind menu behind Claude Code's checkpoints can free context space instead. It can compress a verbose debugging stretch from the midpoint forward while the initial instructions stay intact.

Tomás runs `/rewind`, picks the prompt where the debugging began, and chooses **Summarize from here**. Everything from that point on becomes a summary, shown with a **Summarized conversation** marker. The selected prompt returns to the input field for editing or resending. Summarizing doesn't change files on disk, and the original messages remain in the session transcript.